A GitHub MCP Server is a Model Context Protocol (MCP) server that already has GitHub tools implemented. One example is a `get_repos` tool, made of a schema and a function, which calls GitHub. A developer connects their own server to the GitHub MCP Server instead of writing such tools, and Claude gains the GitHub functionality without the developer producing any of the integration code.